Silence from VoiceOver while you type in, or move through, a text box on a slide in Claude Slides can come from where the deck is open. The problem occurs in Claude Desktop and in Chrome 150, 151, and 152. Opening the deck in a newer browser version avoids it, and the version to use is Chrome 153 or any later release.